**Channel lookup: step zero for `anthropic_beta_claude_tag_slack_channel`**

The Claude Tag API's channel lookup tells you whether a Slack channel is already set up in Claude Tag, and it comes before any Terraform resource for that channel is written. If the lookup doesn't return the channel, add the `anthropic_beta_claude_tag_slack_channel` resource. If it does, the channel is already set up, so import it or write each setting you intend to keep. The first apply permanently clears stored settings that `settings` omits. The API is a beta restricted to Claude Enterprise organizations.